To bill a customer once from an ordinary sentence, a GoHighLevel user needs a draft to review before anything leaves the account. MakeBox's Claude plugin Invoices & Payments for GoHighLevel handles this by preparing one invoice with customer, lines, total and due date, then delivering it through GoHighLevel by email or SMS only once approval is given. The skill responsible is `send-invoice`.